**Does "zero" in zero data retention really mean zero? Eligible feature, eligible model, no exceptions?**

Exceptions exist even then. Under Legacy zero data retention (Legacy ZDR) on the Claude API, Anthropic does not store prompts or responses at rest after the response is returned, except where needed to comply with law or combat misuse. Flagged content and legal holds are outside Legacy ZDR's coverage.

Both fall under retention that applies regardless of arrangement, so switching arrangements doesn't remove them; HIPAA readiness lists the same exclusion. Anthropic's zero data retention article describes what is still retained under a ZDR agreement: https://privacy.claude.com/en/articles/8956058-i-have-a-zero-data-retention-agreement-with-anthropic-what-products-does-it-apply-to